`semrush-keyword-gap` is a skill in Semrush Skills - Automations.app, a plugin listed in the Claude marketplace. Its listed purpose is to plan Semrush Keyword Gap comparisons. It also prioritizes missing or weak terms, and it does so against relevant organic competitors, that is, rivals in unpaid search results.